**When to let an agent do more**

A run of good results is the signal for widening an AI agent's scope, and a single success is not enough. Suppose an agent has produced a good morning briefing several times consecutively. The team can then expand what it is allowed to do on briefings, while other kinds of task are judged on their own record. Claude Academy's course "Building effective human-agent teams" describes this as extending trust one step at a time, separately for each kind of task.